Imagine five product reviews sent to the Claude API in one moderation prompt, with the third one breaking a rule. In Anthropic's Python batch pattern, the reviews are numbered by `enumerate(messages)`, which counts from 0, so that third review is tagged `<message id=2>`. The prompt has Claude report flagged items in a JSON `"violations"` array, and the entry for this review carries the same number. The caller uses it directly as a list index:

```python
for violation in response_obj["violations"]:
    flagged_text = user_comments[violation["id"]]
```

Here `user_comments` is the submitted list and `response_obj` is the parsed reply. The number that links them is the `id` field.